**FAQ: fitting large prompts into a Claude model's context window**

The context window is everything a Claude model can reference while generating a response, the response included. These questions come up when prompts sent to the Claude API get large.

**Most of my prompt is cached. Does that leave more room?**
No. A cached prefix takes up window space just as uncached text does. Prompt caching affects the price of those tokens and has no bearing on whether they count.

**What happens when the prompt is bigger than the whole window?**
The request fails with a 400 `invalid_request_error` whose message is "prompt is too long". Every model responds this way when the input by itself is over the limit.

**Can I check the size before I send anything?**
Yes. The token counting API gives an estimate of token usage ahead of sending messages to Claude, so you can keep requests inside the limit.

**My input fits, but a model older than Claude 4.5 still rejects the request. Why?**
Models earlier than Claude 4.5 return a validation error when input tokens plus `max_tokens` exceed the window size. The beta header `model-context-window-exceeded-2025-08-26` changes that on those models: the request goes through, and generation stops with the `model_context_window_exceeded` stop reason if it reaches the limit.

**My conversations get close to the limit again and again. Which feature helps?**
Use server-side compaction. The server automatically writes a summary of the earlier portion of the conversation, which lets the exchange carry on beyond the context window limit. Compaction is a beta feature, offered for Claude 4.6 and later models and for Claude Mythos Preview.